# Troubleshooting: unclear results when verifying Enterprise Frontier Safeguards

Applies to Enterprise Frontier Safeguards (EFS, beta) on Claude Models on Google Cloud (Anthropic managed), after you turn on EFS for a workspace and send test requests.

**I can't tell where in the bucket to look.**
New objects from the test appear under `safeguards-data/slab/`, inside your organization's folder of the Google Cloud Storage bucket.

**Objects are arriving, but another workspace writes to this bucket too.**
In that situation the objects prove nothing about the new workspace. When a different workspace already sends data to the same bucket, fresh objects can't establish that the new workspace's bucket selection took effect. Ask your Anthropic account team before you send real traffic.

**Objects are arriving, so are Transcripts and Safety Cases working?**
The objects can't answer that question. What lands in the bucket after test requests is Sealed Safety Data. Safety Cases, which your team reviews under EFS, and Transcripts have their own storage setting, and the arrival of Sealed Safety Data is no evidence that either of them arrives. Their storage is checked on the Workspaces page of the Claude Console: select the workspace and find **Cases, transcripts** under **Data retention**.

**The Cases, transcripts entry is absent.**
Hold back real traffic and contact your Anthropic account team.

**The Cases, transcripts entry shows something other than my bucket.**
The response is the same as for a missing entry. Any value besides your bucket means that you contact your Anthropic account team first and send real traffic only afterward.